Commit `a97b9a2` in the anthropics/claude-cookbooks repository holds the last version of the road trip planner code that lived in that repository. At that commit, the Claude Managed Agents example is found under `managed_agents/roadtrip_planner`. The app has since moved to anthropics/claude-quickstarts. The full link to the old code is:

```
https://github.com/anthropics/claude-cookbooks/tree/a97b9a2dc300635f0c26b5e05d0b54bbe0279ee5/managed_agents/roadtrip_planner
```